**Q: I figured the governance tools in MuleSoft's MCP server would all be "fetch" tools. Is that so?**

Not quite. The MuleSoft listing in the Claude marketplace shows three tools with "governance" in their names, and only two of them begin with "fetch": `fetch_governance_services` and `fetch_governance_service_report`. The third is `delete_governance_strategy`. These tools are part of the MuleSoft MCP (Model Context Protocol) server, which the listing says provides governed access to an organization's APIs, agents, MCP servers and LLMs. The listing also shows separately named policy tools, such as `apply_policy_to_instance`.